A contractor supports two customers, a ferry operator on Kubernetes and a coworking chain on Docker Compose. At both, the container that should link Claude to internal tools never connects. He copies one diagnostic command between them, config path included.

The tool he needs is the `doctor` command of the tunnel client in a Claude Enterprise MCP tunnel, but its config path differs by install.

On Helm, `<pod>` is a pod that isn't Ready:

```bash
kubectl -n mcp-tunnel exec <pod> -c tunnel-client -- \
  /tunnel-client doctor --config /etc/tunnel-client/config/tunnel-client-config.yaml
```

On Docker Compose, the command runs in the install's deployment directory:

```bash
docker compose exec tunnel-client /tunnel-client doctor --config /etc/tunnel-client/config.yaml
```

He then fixes whichever check fails. A Helm pod whose status isn't `Running` is treated as an unfinished rollout instead, and a Compose container that isn't running is diagnosed from `docker compose logs tunnel-client`.